**`usage_report()` and `user_usage_report()` in the Anthropic Rust SDK**

`usage_report()` and `user_usage_report()` are two beta resources under `client.beta().organization().analytics()` in the Anthropic Rust SDK, and `list` is the only method on each. `usage_report().list(UsageReportListParams)` requests `GET /v1/organizations/analytics/usage_report` and returns `Page<BetaAnalyticsUsageReportTimeBucket>`. Its sibling, `user_usage_report().list(UserUsageReportListParams)`, requests `GET /v1/organizations/analytics/user_usage_report` and returns `Page<BetaAnalyticsUsageUsersItem>`. The two differ in parameter type, endpoint and item type.

```rust
// a: UsageReportListParams, b: UserUsageReportListParams
let buckets = client.beta().organization().analytics().usage_report().list(a).await;
let users = client.beta().organization().analytics().user_usage_report().list(b).await;
```